Justin Steele, co-founder of the nonprofit funder prospecting platform Kindora, has a background in chemical engineering and philanthropy rather than software development. He had never built web applications before he started coding with AI tools a few years earlier. According to Anthropic's case study, he had handled all of Kindora's development himself through Claude Code since December, shipping features based directly on what users asked for.